**`inferenceCredentialHelperTtlSec` in Claude Desktop on 3P**

`inferenceCredentialHelperTtlSec` controls how many seconds Claude Desktop on 3P (third-party mode) caches the output of the credential helper script, the executable that prints the inference credential. When the cache expires, the script runs again. The value is an integer of 1 or more, and the default is 3600. The app shows the key as "Helper script TTL", and it has been supported since version 1.2581.0. As a consent-required key, it may need user approval when a bootstrap server delivers it.